`skill_display_name`, the readable label in Get Skill Usage rows (beta, `GET /v1/organizations/analytics/skills`, Claude Enterprise plan), is null in several cases besides most members' own skills. Anthropic-provided plugin skills are not resolved. An organization skill or plugin whose name can no longer be found, such as one deleted since, also gets null. So does a row whose `skill_name` is already a display name. Finally, the field is null when display-name resolution is not enabled for the organization.